A fact-checker at an asset manager sees an earnings-per-share estimate in a report and needs to trace where it came from. In reports built from S&P Global's earnings-preview-beta template (anthropics/financial-services), numbers in the text are links that jump to numbered entries in the appendix:

```html
<a href="#ref-1" class="data-ref">$X.XX</a>
```

The general pattern is `href="#ref-N"`, matching an appendix row with the id `ref-N`. The appendix opens by saying, "Every claim in this report is hyperlinked to its entry below. Click any highlighted text to jump here." Its table has four columns: Ref, Fact, Value and Source & Derivation. Rows are grouped under headings such as Quarterly Financials and Valuation, so the fact-checker can also scan related entries together after clicking through to one.